A short description of services, prices and opening hours is enough to get a website draft through Claude. The site might be for a gym, church, clinic, school, law firm, charity, salon, plumber, restaurant, shop or consultant, or it might be a blog, portfolio, online store, landing page, or a wedding or event page that collects RSVPs. The connector that turns the description into a site is WeInc, whose listing says the finished draft, with those details on it, appears in the user's WeInc account in seconds.